**Q: The build script warns that my `access_policies` statement for the Claude Office add-in has a name rule and no GUID rule. Why does that matter?**

Some files don't contain the label's name. Once a tenant turns on co-authoring for files with sensitivity labels, Office can store a label in `docMetadata/LabelInfo.xml` rather than in the document's custom properties, and that file holds the GUID but not the name. A `mip_label_name` rule can't match a label stored only there, so a name-only `deny` lets the file through and a name-only `allow` doesn't admit it.

Pair every name rule with the label's `mip_label_guid` in the same resource, listing each sublabel's GUID for a parent group:

```json
"identifiers": [
  { "type": "mip_label_guid", "equals": "<guid>" },
  { "type": "mip_label_name", "startsWith": "Confidential - " }
]
```